**Anthropic's Opus security partners are all basically doing pentesting, right?**

No, offensive testing was only one of three areas. Anthropic's May 21, 2026 article "How our partners are putting Opus to work for cybersecurity" grouped the Claude Opus partner work this way:

- Testing offensively at scale, meaning attacking your own systems as an adversary would: Wiz, Palo Alto Networks and CrowdStrike.
- Closing the gap between finding and fixing vulnerabilities: Accenture, TrendAI and Deloitte.
- Deploying governed AI into production: PwC.

Four of the seven partners described in detail therefore appeared under remediation or governed deployment and not under offensive testing.